Amara, an organization admin at a publishing house, shared a Claude usage analysis with several editors. One editor says she can open it but cannot see the version that names individual colleagues. Amara wants to confirm which option she chose.

The Compliance API shows the setting. Changing who can open a Smart Report, an aggregate analysis of the organization's usage, produces a `claude_insights_report_sharing_updated` activity. It carries the `report_id` and a required boolean, `attributed_view_allowed`. The boolean says whether, after the change, the members the report is shared with may open the rendering that attributes findings to individual members.

```
GET /v1/compliance/activities?activity_types[]=claude_insights_report_sharing_updated
```

Amara looks for the most recent activity for her `report_id`. A value of `false` explains the editor's experience, because recipients may not open the attributed rendering. The value describes the state after the change, not before it.